Claude Cowork lets a user start other work while a task is still running. Because Cowork handles the full research and formatting loop of a job such as market sizing, the user can open a new session from the sidebar in the meantime. When the running task needs attention, a grey dot appears in the sidebar.